A Claude Platform vendor can accept the Platform Zero Data Retention terms while its own company is still unapproved by Anthropic. The approval remains a requirement, though, on the path where the vendor's customers apply to Anthropic directly for zero data retention (ZDR) on Covered Models. Being approved is enough, and setup of the program is optional. The program that the vendor's company must be approved for is Enterprise Frontier Safeguards.